# Worked example: a session with a screenshot, a search, and a connector

Suppose a user in a Claude Enterprise organization runs a Cowork session on their own machine. They attach a screenshot, ask a question that leads to a web search, and receive an answer with source citations. A connector call also takes place, and its text is kept in a file. This is how each step appears when the transcript is read from the Compliance API endpoint `/v1/compliance/apps/sessions/local/{session_id}/messages`.

**The screenshot.** Binary or structured blocks, such as images and PDFs, are left out. A placeholder following the pattern `[<block type> content not shown]` takes the position of each one:

```json
{
  "type": "text",
  "text": "[image content not shown]",
  "truncated": true
}
```

**The search.** The tool call survives, and its `input` holds the query. The results are non-text items inside a tool result, so they collapse into a single `[N non-text item(s) not shown]` entry, and the tool result block has `truncated` set to `true`. Output from the code execution tool gets the same treatment, with the code still readable in the call's `input`.

**The answer.** Its wording is returned, but the citation metadata linking it to sources is dropped. The `text` block is marked `truncated: true` for that reason.

**The connector call.** The text stored in the file doesn't come back with the call. The `input` contains just a reference to the file, and a saved result gives just the file's path plus a short preview.

A reviewer can see what was searched for and what was answered, but not the picture, the search results, or the citations.